Mei, a data analyst, has written several detailed stories about when her Claude Code plugin's autonomous helper should step in. They are far longer than a short summary, and she isn't sure where in the file they belong.

The agent-development skill in Anthropic's plugin-dev toolkit (repository anthropics/claude-plugins-official) places detailed trigger scenarios in the agent's Markdown body, under a "When to invoke" heading. The `description` field in the frontmatter keeps only a short prose summary and a pointer to that heading. The body holds two to four representative scenarios as prose bullets. Each bullet gives a bolded scenario name, what the situation looks like and what the agent should do:

```markdown
## When to invoke

- **[Scenario name].** [What the situation looks like and what the agent should do.]
- **[Scenario name].** [Same.]
```

Mei picks her two to four most representative stories and rewrites each as one bullet.